# Briefing: What the Memory Store Listing Can and Cannot Filter

**Subject:** arguments of `anthropic_beta_memory_stores`, the data source in the public-beta Anthropic Terraform provider that lists memory stores.

**Arguments available.** There are five: `betas`, `created_at_gte`, `created_at_lte`, `include_archived` and `max_items`. Each is optional, and the data source requires nothing.

**Filtering by creation time.** Two String arguments set the bounds. With `created_at_gte`, only stores created at or after the given time are returned. With `created_at_lte`, only stores created at or before the given time are returned. Each bound includes the time itself.

**Filtering by metadata is unavailable.** A store's `metadata` is a Map of String holding key-value pairs for the user's own use, for example the end user a store belongs to. A store may have at most 16 pairs, with keys of 1 to 64 characters and values no longer than 512 characters. Lists can't be filtered by these pairs. They do come back on each object in the read-only `items` list, where a configuration can read them:

```hcl
data "anthropic_beta_memory_stores" "stores" {}

output "metadata_by_store" {
  value = {
    for s in data.anthropic_beta_memory_stores.stores.items : s.id => s.metadata
  }
}
```

**The role of `betas`.** This List of String concerns the `anthropic-beta` header. The value `agent-memory-2026-07-22` is always sent there, along with the provider's `betas`. Anything listed in the data source's `betas` is added to those values.